An app that wants a note from Claude ahead of each tool call can simply ask for it, with wording such as "Before each tool call, say what you found and what comes next." On a supported model such as Claude Opus 5.5, such notes are progress updates, made visible by the beta Messages API setting `thinking.display` at `"updates"`. The request for them belongs in the system prompt, passed as `system` in the Python SDK's `client.beta.messages.create`.